**The Compliance API came on when our org got EFS. Where's the off switch, and did it just get enabled for our parent org too?**

You don't have an off switch in this case. In a Claude Console organization that has Enterprise Frontier Safeguards (EFS, in beta), such as one set up on Claude Platform on AWS, you can't disable the Compliance API yourself.

The parent relationship doesn't carry it anywhere. If your Claude Console organization sits under a parent organization, the Compliance API spreads neither up to that parent nor across to the other organizations beneath it. A different link does matter: accepting the EFS terms turns the API on for other eligible organizations linked to your Verification Portal profile.